A site reliability engineer at a busy news website is asked to approve a release whose only purpose is to record more detail around an intermittent failure. She wants to know what that release will cost the team.

Anthropic's article "Fix software bugs faster with Claude" (October 28, 2025) lays out the trade-off of this method, called instrumentation: adding logging statements around suspected problem areas and deploying observability improvements to capture more granular behavior during failures.

According to the article, instrumentation yields valuable insights. It also requires production deployments, which introduce risk and extend timelines, and debug logging impacts performance in high-traffic environments such as hers. The team must then wait for the failure to happen again. The article says this cycle of instrumenting, deploying and waiting for reproduction often stretches debugging from hours to days.